**The refusal note for Claude Opus 5.6**

The refusal note tells Claude Opus 5.6 that a safety classifier stopped its response. Send it in a `user` message after the stopped response:

```text
Your response above was stopped by a safety classifier — this is not a tool or API error. The rest of it was withheld, and tool calls in it that had not finished did not run. Do not produce that content again, even reworded. Assume the stop was right. Tell the person that an automated safety check stopped the response and don't guess why it happened.
```

It reduces remarks in which the model calls the refusal a mistake, which can leave users doubting the refusal.